An unexpected bill for API usage puzzled Deepak, a backend engineer who pays for Claude Max and had been coding with Claude Code all week. He believed that his work was covered by the subscription. Then he remembered the API key he had set in his system's environment for an older side project.

That setting explains the charges. If an environment variable named `ANTHROPIC_API_KEY` is set on the system, Claude Code uses that API key for authentication instead of the Claude subscription. The work then results in API usage charges and doesn't draw on the usage included in the plan. This holds for Pro, Max, Ultra, Team, and Enterprise plans alike. A subscriber like Deepak who wants Claude Code to run on the plan's included usage should check whether `ANTHROPIC_API_KEY` is set on the machine.